**Decision Guide: Which Axe Accessibility Skill Fits the Request?**

Deque's Axe Accessibility plugin, listed in the Claude marketplace, has four skills. Each skill's description says when it should be used, and the questions below follow those descriptions. The quoted phrases are examples of matching requests, and "a11y" is shorthand for accessibility.

**Does the Axe MCP Server still need to be installed, configured or connected?**
That is the territory of `mcp-setup`. It is meant for requests such as "set up Axe MCP", "configure the Axe MCP Server", "install axe accessibility tooling", "connect Axe MCP" or "authenticate axe".

**Is the goal to find and fix problems?**
The matching skill is `mcp-audit`. Its example requests include "audit accessibility", "fix all a11y issues on this page", "run the accessibility loop", "remediate accessibility until clean" and "scan and fix localhost".

**Is the user asking for instructions for a repository or a coding agent?**
Such requests belong to `mcp-generate-instructions`, which is meant for phrases such as "generate accessibility instructions", "add axe instructions to my repo" and "bake a11y into my coding agent".

**Does the task touch accessibility while the server's tools are present?**
Then `mcp-usage` applies. Its description sets two conditions that must both hold. The Axe MCP Server tools, `analyze` and `remediate`, are available, and the task involves a topic such as accessibility, a11y, WCAG conformance, keyboard navigation or modal dialogs.